The maintainer of a busy marketplace stores each plugin entry in a file of its own, with a combined `marketplace.json` assembled from them. He wants to catch contributors who misname their file or who edit the combined file by hand.

The `validate-plugins` GitHub action in `anthropics/claude-plugins-community` has two invariants (numbered policy rules) that apply only to such per-file repos. Invariant I6 requires `plugins/<x>.json` to have `.name == "x"`, so the filename and the entry's name agree. Invariant I7 requires that a pull request not edit the assembled `marketplace.json` directly.

Setting the `entries-dir` input, which defaults to `""`, enables both:

```yaml
        with:
          marketplace-path: .claude-plugin/marketplace.json
          entries-dir: .claude-plugin/plugins
```